The **Edit connection** dialog is where the host of an existing Claude Tag Salesforce connector gets changed. To reach it, go to **Organization settings > Claude Tag > Claude's connectors**, click **Salesforce**, open the menu on the credential's row in the **Access from** table, and click **Edit**. In this dialog the setting that the connect form called **Allowed websites** is labeled **Allowed hosts**. Change the host there and click **Save**.